Ordinary internal business purposes of the user's organization are the only permitted use for Thomson Reuters content reached in Claude through the CoCounsel Legal connector. Going through the connector adds no rights to that content. Both the content and any output that contains it remain Thomson Reuters content, bound by the organization's agreement with Thomson Reuters for CoCounsel Legal (the "Agreement") and by the terms on the connector's marketplace listing page. Those listing terms, which set out this rule, are called the Usage Terms.